# Decision guide: an Anthropic telemetry destination has been disabled

A telemetry destination is an endpoint registered to receive traces from the API. The `anthropic_beta_telemetry_destinations` data source of the Anthropic Terraform provider (public beta) lists destinations and shows whether each is active.

**Find the destination.** The optional `workspace_ids` argument returns only destinations that cover at least one listed workspace (`wrkspc_...`), and it matches disabled destinations as well as enabled ones. It accepts up to 100 IDs, sent as `workspace_ids[]`. Passing an empty list returns no matches.

**Find out who disabled it.** `state` says whether the destination receives deliveries, through its nested `enabled` and `disabled` attributes. The read-only `disabled.reason` tells whether a caller or the API disabled the destination, and gives the cause when it was the API. Its nested attributes are `caller`, `invalid_address`, `redirect` and `sustained_failure`.

**Read the error with care.** `delivery_health.traces.last_error` and `last_error_at` describe the latest failed delivery and change as a pair. They stay in place after later successes, and a `last_success_at` that is later than `last_error_at` means a delivery got through after that failure.

**Choose how to enable it again.** Terraform does not change `state`. After the API has disabled a destination, there are these routes:

| Route | Effect | Risk |
|---|---|---|
| Console or API | Enables the existing destination again | The old destination is not replaced |
| `terraform apply -replace` | Produces a new, enabled destination | The old one is deleted first, so export stops if the API refuses the new one |